Whether an end user can lift a restriction right away is visible on their Claude API user profile. If passing an identity check would clear it now, the restriction entry in `enforcement_actions` shows `verify`. If no step is open to them, it shows `null`, and the same `null` appears while a check they already submitted is under Anthropic's review. The field carrying this value is `action`.